**`denyRead` in `SandboxFilesystemConfig`**

`denyRead` lists the file path patterns that are denied read access in sandbox mode. In the TypeScript Agent SDK it is an optional `string[]` on `SandboxFilesystemConfig`, the type of the `filesystem` object within the `sandbox` option, and its default value is `[]`. A companion property, `allowRead`, can re-open paths for reading inside a `denyRead` path, and it belongs in the same `sandbox` option as `denyRead`.

```typescript
sandbox: {
  enabled: true,
  filesystem: { denyRead: ["/home/dev/archive"] }
}
```